**A friend told me that if I watch the `launch-demos/` folder in Anthropic's claude-code-playground repo, I can spot upcoming models before they're announced. Does that work?**

No, that won't work. Entries in the `launch-demos/` directory of anthropics/claude-code-playground are added on or after a model's launch day, not ahead of it. They also only ever reference publicly available models, so an unreleased model is not named in any entry. What the directory gives you is a look back at demos shown at model launches, with the exact prompt and setup so you can reproduce them once the launch has happened.